Kwame is designing a database table that mirrors his organization's Claude Workspaces for a reporting tool. Before writing any code, he needs to know which columns to plan for when he pulls one Workspace's record.

The Claude API's Get Workspace endpoint, `GET /v1/organizations/workspaces/{workspace_id}`, answers with a `Workspace` object when the call succeeds with status 200. Anthropic's example response for this endpoint contains eleven fields: `id`, `archived_at`, `compartment_id`, `created_at`, `data_residency`, `display_color`, `external_key_id`, `name`, `tags`, `type` and `user_profile_id`.

In that example, most values are strings, while `data_residency` and `tags` are nested objects. Kwame therefore gives the flat fields their own columns and stores the two nested objects as JSON, so that their inner keys survive intact.